Fixing a flagged vulnerability does not prove it is gone, and a platform engineer who maintains deployment configuration knows this well. He asks whether a scanner in Claude Code will check its own fixes, and whether it could keep looping indefinitely.

The Aikido Security plugin for Claude Code answers both questions. When its scan finds vulnerabilities, the plugin applies remediation guidance, meaning instructions for correcting the issue, and then scans again. It repeats this fix-and-re-scan cycle until the code is clean, up to three times. The re-scan is what checks whether the applied fix cleared the finding, and the limit of three keeps the cycle bounded. For the engineer, the cycle applies to Infrastructure-as-Code misconfigurations in files he changed, alongside static analysis (SAST) vulnerabilities and exposed secrets.